# Questions about the "Your own server certificate" option for MCP tunnels

These answers apply to a Claude Enterprise MCP tunnel on Kubernetes where you issue the proxy's certificate yourself and the certificate authority (CA) key stays outside the deployment.

**Can an intermediate CA issue the certificate?**
No. Create a self-signed root CA in your certificate system, save its certificate as `ca.crt`, and issue `tls.crt` and `tls.key` straight from that root.

**Which names go on the certificate?**
There are two choices, both built on the domain shown on the tunnel's page. One is the wildcard `*.<your-tunnel-domain>`. The other lists each route's hostname. A route maps a name to an internal MCP server, so a route called `docs` on `abc123.tunnel.anthropic.com` has the hostname `docs.abc123.tunnel.anthropic.com`.

**Why can't the CA serve other systems too?**
Sharing opens a path to impersonation. Someone with one of the tunnel's connect tokens can pose as your proxy once they get your CA to issue a certificate for the tunnel domain. Dedicate the CA to the tunnel.

**Does another install need a fresh CA?**
Not if a CA that you created for this option is active on the tunnel. The tunnel holds only two CAs, and a new one uses up a place. Take the existing `ca.crt`, and skip both creating a CA and adding it.

**The server certificate check failed. Can the deploy go ahead?**
No. With a new CA, the order is to add it to the tunnel with an Owner, run the check, and proceed only on a pass. After that, replace the `certificates` block in `values.yaml` and create the Secret (namespace `mcp-tunnel` here):

```yaml
certificates:
  serverCertSecret: tunnel-tls
```

```bash
kubectl -n mcp-tunnel create secret generic tunnel-tls \
  --from-file=tls.crt --from-file=tls.key
```